**Q: A colleague told me the Teamtailor plugin for Claude can attach a screening question to a job but has nothing for creating or retiring questions. Is that so?**

Your colleague is mistaken on the second point. The Teamtailor plugin's tool list in the Claude marketplace does include `add_job_question` for adding a question to a job, but it also includes `create_question`, `get_question` and `archive_question` for making, retrieving and archiving questions. Other job-related tools are `get_job` and `get_job_pipeline`, which fetch a job and its hiring pipeline, `add_job_skill_or_trait` for required skills and traits, and `add_job_interview_kit` for interview kits.